A developer who must label large numbers of messages, route requests, pull fields out of text or staff sub-agents needs speed and low cost. On Claude Platform, the model meant for such high-volume, latency-sensitive work is Claude Haiku 5.5. Max output is 128K and the context window is 1M. As the current Haiku, it follows the previous-generation Claude Haiku 4.5.